**After the EDR sensor package for the Claude Cowork VM is signed and deployed, is it set-and-forget? Are its updates verified too?**

No on both counts. Your endpoint detection and response (EDR) vendor maintains the package, and the signature Claude Desktop checks applies to the package file alone. Updates that the sensor downloads afterward aren't covered by it. Signatures also expire within two years, which means you will have to get a re-signed package from your vendor and deploy it. This concerns the integration that runs a sensor in Cowork's local virtual machine (VM), in beta for Team and Enterprise plans.